Claude Mythos 5.1 and Claude Mythos 5 are active models in Claude in Amazon Bedrock, the Messages API on the `bedrock-mantle` endpoint. Claude Mythos 5.1 has the model ID `anthropic.claude-mythos-5-1`, and Claude Mythos 5 has `anthropic.claude-mythos-5`. Both have limited availability, and their access status reads "Active (verification required)". Neither belongs to the group of models open to all Amazon Bedrock customers.